**Q: I'm new to writing skills for a shared agent. What is the description supposed to contain, if we follow the contributing template in Anthropic's single-agent-loop-kit?**

Two things, stated briefly: what the skill covers and when to load it. The skill-shipping checklist in the kit's `CONTRIBUTING-skills.md` template limits this to one or two sentences. A second checklist item says the description must not overlap with any existing skill, and it tells authors, "Read the others first." So go through the skills already in the agent before you write yours. Both items are among the conditions that must all be true before the skill is ready for review by the central agent team.